**Briefing: personal connectors arrive in Claude Tag channels**

On September 24, 2026, Anthropic announced that Claude Tag supports personal connectors in channels. Claude Tag is a beta product that lets a team add Claude to a Slack channel, where Claude works alongside the team. A connector links Claude to another tool, such as Google Drive or GitHub, and a personal connector is one that an individual has connected to their own Claude account.

**What changed.** Claude can now use a person's own connectors for a request that the person makes in a channel. Two limits come with this: nobody else can use those connectors, and the person who owns them controls how the output is presented.

**What came before.** Until this launch, Claude Tag could only use the connectors that an admin had attached to the channel. Anthropic says most organizations keep that list short on purpose, because "they want access to follow the person, not the channel."

**What is now in reach.** According to Anthropic, most of what people need in a channel sits behind their own login. Its examples of tools that a person can now call on include:

- their calendar
- their drive
- their assigned accounts on the CRM
- their staging deploys

The rule Anthropic gives is that whatever a user has connected to their Claude account, they can access in the channel.

**Availability.** As of the September 24, 2026 announcement, personal connectors in Claude Tag were rolling out on Team plans, with Enterprise plans to follow.